**I keep seeing "prefix check" mentioned for Claude Mythos 5.2. What is it, and does it matter on Amazon Bedrock?**

The prefix check catches edits to the earlier part of a conversation. It fails when you change `system`, `tools`, or earlier messages mid-conversation and then send thinking blocks back. Claude Mythos 5.2 answers a request that fails the check with a 400 error.

On Amazon Bedrock it matters a lot, because that error is a breaking change from Claude Mythos 5.1 there. If your code edits any of those three things between requests, run the prefix check test against `claude-mythos-5-2`, fix every `prefix_binding_mismatch` entry it surfaces, and keep the conversation history append-only. An append-only history also keeps the prompt cache warm.